**Q: I'm starting the Claude Cookbook guide "Content policy enforcement with Claude." Do I need to rewrite our policy as structured rules before Claude can use it?**

No. The guide's sample policy is a set of numbered prose clauses, written for humans the way a policy team would write them. Translation is the job of the compiler, the stage where Claude reads the policy and emits a JSON ruleset. Each numbered clause becomes one or more machine-checkable rules over the extraction schema, which defines the typed fields pulled from each piece of content. When a clause can't be reduced to the available fields, the compiler has to say so explicitly: the clause is listed under `uncompilable` rather than dropped. The sample policy is synthetic and isn't compliance guidance.